**Q: An MCP server connects ten turns into a session and brings new tools. How do I expose them to Claude without losing its earlier thinking?**

Leave `tools` untouched. On Claude API models with preserved thinking, such as Claude Mythos 5.1, adding a non-deferred tool to that parameter invalidates the thinking already in the conversation. Append a `role: "system"` message containing a `tool_addition` block, and send the beta header that applies to your case.

The method is the same when a plugin connects or when your own code introduces a tool. Removal works in parallel: append a system message with a `tool_removal` block, again with the applicable beta header. These are system messages, so place them after the newest user message and keep them in the history on later requests.